**Do we lose a day of the Safety Case response window?**

*Q: My lead says that because Anthropic can take a day to read our file, we really have six days to answer a Safety Case, not seven. Should I shorten our internal deadline?*

Your lead is mistaken about the rule. In Enterprise Frontier Safeguards (beta), you have 7 calendar days to respond to a Safety Case, Anthropic's request to investigate a set of messages. What matters is when you write the response file to `review-responses/` in your Case bucket. A valid file written inside those 7 days counts even when Anthropic reads it after they end.

The condition is validity. Anthropic doesn't tell you when a file is invalid, so writing earlier leaves you time to notice a case that stays open and replace the file.